# Model profiles for cost planning: Opus, Sonnet, Haiku

Each entry gives a Claude API model ID, its price per million tokens and the kind of work it is recommended for.

### `claude-opus-5-6`
Input costs $4.00 and output costs $20.00 per 1M tokens. Opus is the default for most tasks, so a new feature begins here unless one of the cases below applies. A request such as "Explain quantum computing" is a typical example.

### `claude-sonnet-5-6`
Input costs $2.00 and output costs $10.00 per 1M tokens. Both rates are 50% of the `claude-opus-5-6` rates. Sonnet is the suggested choice for high-volume production workloads, for instance a service that summarizes a steady stream of documents.

### `claude-haiku-5-5`
Input costs $0.10 and output costs $0.50 per 1M tokens, the lowest prices of the three. The recommendation is narrow: use Haiku only when a task is simple and speed-critical. Large volume alone points to Sonnet.

A positive/negative classifier is a good Haiku example. In the Python SDK it can request low effort by passing the `output_config` argument to `client.messages.create(...)`:

```python
import anthropic

client = anthropic.Anthropic()

simple_response = client.messages.create(
    model="claude-haiku-5-5",
    max_tokens=1024,
    output_config={"effort": "low"},
    messages=[{"role": "user", "content": "Classify this as positive or negative"}]
)
```

### Reading the numbers together
For each of these three models, an output token costs five times as much as an input token. A workload of one million tokens in and one million out comes to $24.00 on `claude-opus-5-6`, $12.00 on `claude-sonnet-5-6` and $0.60 on `claude-haiku-5-5`.